**Q: New to this. If my staff fill in forms on Oneteam, can Claude see what they answered, and will the answers be readable?**

Through the Oneteam connector, Claude can list your forms and surveys and read submissions. Oneteam states that the answers are "resolved to human-readable values," so they arrive in a form that a person can understand. The tools for forms and surveys include `list_forms`, `list_surveys` and `get_form_submissions`. Survey results can also be queried as part of the connector's reports and analytics features. All of these tools operate on one Oneteam organisation that you belong to.